The linked Enterprise Frontier Safeguards (EFS) pages that accompany Anthropic's Amazon Bedrock guide for platforms describe Claude Platform, not Bedrock. A platform, that is, a company serving Claude to its own end customers, has to adapt them as it reads. Steps about workspaces become steps about end customers' projects, or about requests sent without a project. Storage is set up through AWS. Safety Cases, raised when automated review finds possible misuse, come only as files, and alerts for new ones use S3 event notifications.